For an agentic workflow on the Claude API that needs response inclusion control over web search, the basic `web_search_20250305` and the filtering `web_search_20260209` both fall short. The third and newest version supplies that control and still offers dynamic filtering, the code step that trims results ahead of the context window. Its default status matches `web_search_20260209`: no eligibility for HIPAA readiness, Legacy ZDR or EFS ZDR, where ZDR means Zero Data Retention. Set the tool's `type` to `web_search_20260318`.